**I'm defining a data class for Claude Tag allow rules. Which fields should I expect on a freshly created one?**

Creating an allow domain entry through the Claude Tag API (beta, Claude Enterprise organizations only) returns an object of type `bundle_domain`. With only `match={"hosts": ["status.example.com"]}` sent, it looks like this:

```json
{
  "type": "bundle_domain",
  "id": "apr_01Tk7mWb4XcQ9dF2yLs8Vn3e",
  "bundle_id": "capp_011CZkZjLP1cWxj5EtMmdgbq",
  "match": {
    "hosts": ["status.example.com"],
    "ports": [443],
    "methods": ["GET", "HEAD", "OPTIONS"],
    "path_patterns": null,
    "condition": null
  },
  "action": { "type": "allow" },
  "read_only": false,
  "created_at": "2026-12-16T10:12:45Z",
  "updated_at": "2026-12-16T10:12:45Z"
}
```

The `match` object holds more than you sent because the defaults are filled in: port 443 and three methods. Let `path_patterns` and `condition` be nullable in your class, since both come back as `null` here.